**Stopping or changing a tool call before it executes**

In the Claude Agent SDK's agent loop, Claude requests tool calls and the SDK runs them, feeding results back automatically. A developer may want to step in between the request and the execution, whether to intercept a call, alter it, or prevent it from running at all. The Agent SDK feature that makes those three actions possible, in Python and TypeScript, is hooks.